Shortening, paraphrasing or restyling is tempting when a long passage goes into a Claude agent's system prompt, but for the financial guidance Anthropic asks for a verbatim copy. There is one exception. An agent whose job includes sending payments omits the sentence that starts `Never initiate` and the one that starts `Prepare the payment request`, which together tell Claude to leave the release of money to a human. In their place, a person approves every payment call. The text in question is the "Payments, account numbers, and financial records" block.